# Worked example: a first-week plan, from request to edited doc in Claude

A People partner picks a first-week plan as her first task for Claude. She has written several, so she can judge the result. She works in a Claude project, a space whose files and instructions every chat in it uses, holding the onboarding template, the manager's notes, and the leave addenda.

**The request** covers audience and form, sources, and gaps:

```text
Draft the first-week plan for our new Senior Data Engineer, who starts in London on Monday 21 September. Make it a doc I can share with the hiring manager to edit.

Build it from our onboarding template and the hiring manager's notes in this project, and use the leave addendum for London. Only name systems and people that appear in those files, and cite the files you used.

List any assumptions you made at the end. Where something is missing or the hiring manager still has to confirm it, say so in the plan instead of filling it in.
```

The plan opens beside the chat as an editable doc.

**The check** comes before sharing. She opens every cited file to match dates, names, and systems, confirms that the London addendum was used, compares the plan with one she wrote earlier, and asks the manager about each "to confirm" item. She reports errors in the same chat and asks Claude to correct them.

**The handoff** uses Claude Docs, where teams share and edit documents inside Claude. Nobody else can open the plan until she clicks **Share**, adds the manager, and grants edit access. The manager comments on one item. She replies with **Send to Claude** checked, and Claude can then make that edit in the doc.